# Code review: an RCP exception for EFS customer-owned storage

A platform team is preparing customer-owned storage on Amazon S3 for Enterprise Frontier Safeguards (EFS), a Claude Platform beta. One of its workspaces also uses a customer-managed encryption key in AWS KMS. The team submitted this change to its resource control policy (RCP), the AWS organization policy that blocks outside principals:

```json
{
  "Sid": "EnforceOrgIdentities",
  "Effect": "Deny",
  "Principal": "*",
  "Action": ["sts:*", "s3:*", "kms:*"],
  "Resource": "*",
  "Condition": {
    "StringNotEqualsIfExists": {
      "aws:PrincipalOrgID": "o-exampleorgid",
      "aws:PrincipalAccount": "804820989669"
    },
    "BoolIfExists": { "aws:PrincipalIsAWSService": "false" }
  }
}
```

**Placement: correct.** The new `aws:PrincipalAccount` line sits next to `aws:PrincipalOrgID` under `StringNotEqualsIfExists`. A separate line is right here because the statement listed no accounts before. Had it listed some, the ID would join that list.

**Account ID: correct for the bucket.** Anthropic assumes the IAM roles you create from account `804820989669`, then operates in Amazon S3 and AWS KMS as those roles.

**Missing account: change requested.** The statement denies `kms:*`, and Anthropic calls a workspace's customer-managed key from a different account, `915198916910`. Add that account under `aws:PrincipalAccount` as well. Two keys are involved: the workspace's customer-managed key, and the bucket's own KMS key, which is the bucket's default encryption key for what Anthropic writes. They are separate.

**Scope: approve knowingly.** The exemption applies to all principals in Anthropic's account, across each action and resource this statement covers. Narrowing it should work, yet Anthropic has observed the Claude Console's **Test setup** succeed only with the account-wide exception.